Keeping a secret out of both state and saved plans takes two measures with the Anthropic Terraform provider. State is covered by write-only arguments, whose names end in `_wo` and which include vault credential secrets, because state never stores them. A saved plan, however, will contain a secret that was typed into the configuration or supplied by an ordinary variable. To avoid that, the secret should come through a variable declared with `ephemeral = true`.